The key listing came back one entry short. A developer at a 3D-printing quote service had set up her own worker on a shop-floor machine last week, and after a database restore of self-hosted Claude Managed Agents its credential is absent from the `list-keys` output.

The backup predates that credential. Environment keys, which workers use to authenticate, return to their state at backup time, so any key created later is gone. The fix is to give the worker a new key with the `mint-key` subcommand of `cma-server-admin`. She runs it from the old archive's top directory, in the terminal whose client points at the server, with the environment's ID after `-env`:

```bash
echo "$ANTHROPIC_API_KEY" | ./cma-server-admin mint-key \
  -base-url http://127.0.0.1:8400 -env env_01595EKxaaTTGwwY3kyXdtbs -key-file -
```

This step applies to workers that you run yourself and whose key is missing.